Oskar is a junior developer at a furniture retailer, and he has been asked to write up last week's inventory-sync failure. He has never written such a review and does not know what belongs in it.

The incident-response skill in Anthropic's Engineering plugin includes a template for a postmortem, the review written after an incident is resolved. It opens with this header:

```markdown
## Postmortem: [Incident Title]
**Date:** [Date] | **Duration:** [X hours] | **Severity:** SEV[X]
**Authors:** [Names] | **Status:** Draft
```

Nine sections follow. Summary is 2-3 sentences in plain language. Impact lists users affected, duration of impact, and business impact if quantifiable. Timeline records events with times in UTC. Root Cause gives a detailed explanation, and 5 Whys traces the symptom back through successive causes. The document ends with What Went Well, What Went Poorly, Action Items and Lessons Learned.

Oskar's document starts with the status Draft.